A company that signed up for the Claude API last week has little usage history, so it may start with limits under the standard figures, in the Evaluation tier. As it uses the API over time, it can reach a higher level. Its history of usage and its account standing decide the placement automatically, and the level that results is called the organization's usage tier.